The analytics team where Sanjay works uses Claude Platform on AWS. He found a command for retiring a vault credential, but it points at `api.anthropic.com`, and he needs the form that matches his team's setup.

On Claude Platform on AWS, the beta Archive a Credential call is a `POST` to a regional host, `aws-external-anthropic.$AWS_REGION.api.aws`, with the same path. The example sends `anthropic-version: 2026-10-21`, `anthropic-beta: managed-agents-2026-04-01` and `anthropic-workspace-id: $ANTHROPIC_AWS_WORKSPACE_ID`:

```bash
curl https://aws-external-anthropic.$AWS_REGION.api.aws/v1/vaults/$VAULT_ID/credentials/$CREDENTIAL_ID/archive \
    -X POST \
    -H 'anthropic-version: 2026-10-21' \
    -H 'anthropic-beta: managed-agents-2026-04-01' \
    --aws-sigv4 "aws:amz:$AWS_REGION:aws-external-anthropic" \
    --user "$AWS_ACCESS_KEY_ID:$AWS_SECRET_ACCESS_KEY" \
    -H "x-amz-security-token: $AWS_SESSION_TOKEN" \
    -H "anthropic-workspace-id: $ANTHROPIC_AWS_WORKSPACE_ID"
```

Sanjay sets his region, workspace ID, vault ID and credential ID. In this form the workspace ID goes in a header.